"`thinking` or `redacted_thinking` blocks in the latest assistant message cannot be modified" is a Claude API 400 error with a two-step fix. First, return the whole assistant message exactly as it was received, with its thinking blocks untouched. Second, append the `tool_result`, the block that carries the output of the tool that Claude called. The error arises during tool use, when an application edits those thinking blocks before continuing the conversation.